"AI Capabilities and Limitations", a Claude Academy course, is built around four core topic sections. In order, they are Next Token Prediction, Knowledge, Working Memory and Steerability. Every one of them holds two lessons: the first carries the topic's own name, and the second is a "Try It Out" lesson. The Steerability section, for example, contains "Steerability" and then "Try It Out: Steerability".